**Knowing whether thinking can be turned off**

Turning thinking off is requested with the thinking type 'disabled'. The Anthropic Terraform provider tells a configuration whether each model accepts that type. A model without thinking support shows true. False appears only, and always, when the model answers a request carrying 'disabled' with a 400. Even with a true value, something else can cause rejection, for instance an effort level the model does not permit while thinking is off. In the `anthropic_models` data source, this flag is the `supported` Boolean of `items.capabilities.thinking.types.disabled`.

```text
items.capabilities.thinking.types.disabled
  supported  (Boolean, read-only)
```